Effort level in Claude Enterprise is the user's choice of how much thinking Claude applies to each response. Higher effort levels consume more tokens than lower ones, which makes effort a second consumption lever alongside model choice, itself a direct and significant driver of spend. Admins should encourage users to reserve Max effort for only the most demanding tasks and to use lower effort for routine ones.